**Choosing a Claude Code automation by need**

Connecting to a database, an API, a browser or documentation calls for an MCP server. Formatting on save, linting or blocking edits automatically when a tool event occurs is work for a hook. Parallel, specialized review or analysis suits a subagent. A repeatable task, a workflow or packaged expertise fits a skill, which Claude can invoke or a user can call with `/skill-name`, and an installable collection of skills is a plugin. This overview comes from `claude-automation-recommender`, the skill in the claude-code-setup plugin in anthropics/claude-plugins-official.